The MXC backend is an experimental Windows backend of the Anthropic Sandbox Runtime (srt), selected with `windows.backend: 'mxc'`. It runs commands in an MXC BaseContainer, where the OS applies the filesystem and network policy for each command. As a result there is no install step, no sandbox user and no ACL changes. It needs a Windows build with the BaseContainer tier, and MXC's AppContainer tiers are never used.

```json
{ "windows": { "backend": "mxc" } }
```